A video-production agent launches renders that finish minutes later while the conversation carries on. One render is still going when the agent's message thread gets long enough to be summarized, and the developer plans to deliver the result to the replacement thread.

That delivery cannot succeed. Threshold compaction on threads (beta headers `message-threads-2026-08-12` and `compact-2026-01-12`) stops at the token trigger and returns a `compaction` block. Because threads are append-only and that response is not stored, the conversation moves on by starting a new thread from the summary. With async tools, whose calls can still be running at that point, the new thread can't accept the later results of such a call.

The agent should check for unfinished calls before it restarts. Thread compaction is available on the Claude API, Claude Platform on AWS, and Claude in Microsoft Foundry.